**Need to see which of our own people read from the Compliance API last week. Is that Access Transparency?**

No, that is a job for the standard event types in the Compliance API Activity Feed. Those cover your organization's own activity: your API calls, your admin actions and your Compliance API reads. Access Transparency answers a different question, namely whether Anthropic personnel viewed your covered content, and it does not cover anything your own organization does. Both kinds of record arrive on the same Activity Feed, so separate them by type: `anthropic_access` is a human view by someone at Anthropic, and your team's actions appear under the standard types.